**Refused access to an encryption key or storage bucket**

If access to your encryption key or storage bucket is refused while you fetch a flagged message through the Claude API's beta Compliance API, the Get Review Item call (`GET /v1/compliance/review/items/{item_id}`) can fail with status 400. Look in the error body at `error.details.error_code`. The values that signal this refusal are `storage_bucket_unreadable`, `customer_storage_refusal_unattributed` and `cmek_key_disabled`.